**Pre-run pricing of a measured latency search**

A measured latency search weighs many speed changes to a Claude API workload against an eval. Its first price is set before any request runs: token counts taken from the logs or the code are combined with current Claude model pricing, and the resulting range is labeled an estimate. That changes after the baseline run, in which the current setup runs alone. From then on, the baseline is priced from its measured cost per request.